To keep a Claude Managed Agents (beta) session from spending past a limit, don't build a loop that reads usage and halts the session. The platform can do the enforcement: it tracks the session's list cost, meaning consumption priced at public list rates, as work proceeds. When the total hits the cap you chose, every thread stops ahead of its next model request. You get this hard cap by setting a session budget, whose amount is expressed in cents (`"500"` for $5).